An AWS access key ID, a secret access key and a session token are the credentials that authenticate the sample request for reading a Managed Agents session on Amazon Bedrock. The key pair feeds SigV4 request signing with `aws:amz:$AWS_REGION:bedrock`, and the token goes into a header named `x-amz-security-token`. The same `$AWS_REGION` value also determines the host, `https://bedrock.$AWS_REGION.amazonaws.com`. This is how the example for the Claude API's beta Get Session (Amazon Bedrock) endpoint is addressed and signed.